Computer use in the Claude Code CLI, which lets Claude control apps and see the screen on macOS, depends on being authenticated through claude.ai. Third-party providers such as Amazon Bedrock, Google Cloud's Agent Platform and Microsoft Foundry don't offer it. If `/mcp` has no `computer-use` entry, check how the session is authenticated as part of troubleshooting.